# Decision guide: Anthropic withheld git for a self-hosted session

A runner in a Claude Code self-hosted environment (public beta on Team and Enterprise plans) that starts with `--use-anthropic-git-proxy` asks Anthropic to serve git for its sessions. When Anthropic doesn't serve one, the session fails to start and a runner on v2.1.267 or later logs `the server withheld Anthropic-managed git for this session`. A previously healthy runner can log this without any change from you. The next move depends on where the session's repositories live.

**Is any repository outside github.com?** Turn the proxy off for that environment's runners. Serving is all or nothing: a session with two github.com repositories and one on GitHub Enterprise Server gets none of the three served. Turning it off takes four steps:

1. Remove the flag.
2. Give the runner git credentials.
3. Allow it to reach every git host its sessions use on port 443 or 22.
4. Restart the runners so that they register without the proxy.

Each failed session then has to be started again.

**Are all repositories on github.com?** Escalate. Anthropic keeps the reason on its side, so report the failure to your Anthropic account team and include the session ID printed in the `withheld` line.

**Do your runners depend on URL rewrites?** Factor that into whether to use the proxy: `--git-host-rewrite` and `--git-ssh-rewrite` have no effect on any repository that it serves.

**Once the cause is fixed,** restart the runners that failed the sessions. After that, either each session's creator sends a message in their session or an Owner selects **Retry**.